**Briefing: Global Premier Partners on the Claude Service Partners Page**

*Subject.* Global Premier is one of the tiers in the Service partners directory of the Claude marketplace. The firms shown in this tier include Accenture, Bain & Company, Boston Consulting Group, Capgemini, Cognizant and Deloitte. The descriptions below are the firms' own claims from their listings.

*Accenture.* The firm calls itself a global professional services leader with 779,000 people. It says it helps enterprises reinvent with AI, cloud and digital technologies, working through strategy, consulting, technology and operations.

*Bain & Company.* Bain presents itself as a global consultancy.

*Boston Consulting Group.* According to its listing, the firm pairs over 60 years of deep domain knowledge with applied AI shaped by its practitioners.

*Capgemini.* This firm's listing describes an AI-powered global business and technology transformation partner. It cites nearly 60 years' heritage and 420,000 team members in 50+ countries, and it names strategy, technology, design, engineering and operations as the areas its services cover.

*Cognizant.* In its own account, Cognizant helps clients modernize technology, reimagine processes and transform experiences.

*Deloitte.* Audit, consulting, tax and advisory services make up the offering that Deloitte lists. The firm says its clients include nearly 90% of the Fortune 500 and more than 8,500 U.S.-based private companies.